Four hundred employees at a publishing house already have Claude's browser extension. Gareth, who manages their devices, hears that an owner plans to switch the panel to the version that saves sessions to history, and he begins drafting instructions for everyone to remove the extension and add it again.

He can delete the draft. When an Enterprise organization already uses Claude in Chrome, the extension that lets Claude read, click and navigate websites, its users see the Cowork side panel automatically once Cowork in the cloud is enabled. Users don't need to reinstall anything. The owner enables Cowork in the cloud in Organization settings > Cowork, and the side panel then runs as a Claude Cowork session in place of the classic side panel. Cowork in the cloud isn't available with the HIPAA configuration applied to Claude Code (local mode) and Cowork (local mode).